**Does moving vault credentials into AWS Secrets Manager give me per-group access control on a self-hosted Claude Managed Agents server?**

It doesn't. The server uses one identity for its secret manager, and that identity reads the whole prefix, the name prefix such as `cma-server/prod/` that you reserve in the `secret_store` settings. Everything that a deployment writes under its prefix is within that identity's reach. The same holds for Google Cloud Secret Manager and HashiCorp Vault, and on Azure Key Vault a role covers the entire key vault.

When two groups must not be able to reach each other's credentials, run a separate deployment for each group. Every deployment needs its own identity and its own prefix, or on Azure its own key vault.